**Finding out why a Slack channel has a given Claude setting**

A Claude setting in effect in a Slack channel can come from three places: the channel itself, its workspace, or the Claude Tag **Slack** page. To trace a value, you need both the effective settings and their origins. The Claude Tag API (beta, Claude Enterprise plan) returns the first in `settings` and the second in `sources` when a GET request for the channel, identified by its `slch_` ID, adds `include_inherited=true`:

```
GET /v1/organizations/claude_tag/slack_channels/$CHANNEL_ID?include_inherited=true
```